**Four beta reasoning controls to watch for on Google Cloud**

Showing thinking titles, displaying thinking progress updates, setting task budgets or changing effort for individual messages each means using a beta feature. An application that skips those four can still set effort, switch thinking off, and use the adaptive, extended, interleaved and preserved forms of thinking, none of which is marked beta. These labels describe the Messages API as offered through Claude Models on Google Cloud (Anthropic managed), where requests reach Anthropic's Claude API by way of a Google Cloud project.